A single coding task can call for changing project files, executing a command, looking up documentation online and using a specialized tool for a database or an API. One command-line assistant from Anthropic has a capability for each of these needs. The four are called file operations, terminal access, web access and support for MCP servers, which supply additional tools once connected. The assistant that includes all four is Claude Code.